# Troubleshooting: gateway models are missing from `/model` in Claude Code

**Symptom:** `CLAUDE_CODE_ENABLE_GATEWAY_MODEL_DISCOVERY=1` is set and `ANTHROPIC_BASE_URL` points at an Anthropic Messages-format gateway, but the `/model` picker lacks some or all of the models that the gateway lists at `/v1/models`.

**No credential resolved.** Start a session with `claude --debug` and search the debug log for this line:

```
[gatewayDiscovery] skipped
```

It means Claude Code found a value for neither `Authorization` nor `x-api-key` and didn't attempt discovery. A credential that exists only in `ANTHROPIC_CUSTOM_HEADERS` produces the same skip.

**The endpoint redirects.** Claude Code refuses to follow a redirect on the discovery request, which keeps the credential away from the redirect target. An upgrade from `http` to `https` counts as a redirect, and the failure is silent. Make `/v1/models` answer directly at the base URL you configured.

**The ID fails the filter.** An entry survives only if `claude` or `anthropic` appears somewhere in its `id`, in any letter case. Both `vertex_ai/claude-sonnet-4-6` and `bedrock/anthropic.claude-sonnet-4-5` qualify, while an alias like `team-coder` is ignored. If only the provider-prefixed IDs are absent, check the client version: before v2.1.223 the `id` had to start with one of the two words. A developer who needs a Claude model served under a non-matching alias can add it by hand with Claude Code's model configuration variables.

**An administrator restricted the list.** The `availableModels` managed setting also applies to discovered models, so a model it doesn't allow is never added, whatever the gateway returns.